`npm run build`, `npm start` and `npm run typecheck` are scripts in the copilot-kit-ag-ui quickstart, a finance chat app on Claude Managed Agents and CopilotKit.

```sh
npm run build
npm start
npm run typecheck
```

The first builds the front end to `web/dist`. The second runs the server without watch and serves `web/dist` if that folder is present. The third checks types across both workspaces. The project has no tests, so changes are verified by running the app.